**Integration status symbols in the corporate-legal setup**

The cold-start-interview skill of Anthropic's corporate-legal plugin (anthropics/claude-for-legal) has Claude report every integration in one of three states. ✓ means connected and tested. ⚪ means configured but not verified, and comes with a one-line how-to for confirming it in the MCP settings. ✗ means not found, and the report names the manual alternative the feature falls back to and explains how to connect. A user who sets up a connector later re-runs the check:

```
/corporate-legal:cold-start-interview --check-integrations
```